A remediation plan in phases that can proceed alongside feature work is one of the outputs Claude is told to produce when reviewing technical debt with Anthropic's Engineering plugin. Accompanying it is a list ranked by priority, which includes estimated effort and a business justification for every item. These instructions form the Output part of the `tech-debt` skill, located at `engineering/skills/tech-debt/SKILL.md` in anthropics/knowledge-work-plugins.